`scopes` and `omitOfflineAccess` are attributes of the `inferenceVertexWorkforceOidc` object, which describes the OpenID Connect provider for Vertex Workforce Identity in Claude Desktop on 3P. `scopes` is a space-separated string that defaults to `openid profile email offline_access`. `omitOfflineAccess` is a boolean to turn on only if the identity provider rejects `offline_access` on this client. The cost of turning it on is that users sign in again each time the token expires.